**Somebody on my team changed one of our Claude Code agents last week and nobody remembers touching it. Is there a log that says which settings were edited?**

Yes. The Compliance API's activity feed, `GET /v1/compliance/activities`, has an activity type named `ccr_agent_updated` that is recorded when a Claude Code agent's configuration is updated. Match the entry to your agent through `agent_id`, which looks like "cagt_01HX...". Then read the `updated_fields` array, which lists the names of the configuration fields that the update included. Typical names there are "display_name", "system_prompt_addendum" and "guest_policy". The entry also has an `actor` field, and filtering with `activity_types[]=ccr_agent_updated` keeps other activity types out of the results.